Smooth viewport camera control and interactive fullscreen editing are the two features advertised for diagrams that Claude draws in a hand-drawn style on request. A user asks Claude for the diagram, and Claude creates it using Excalidraw. The marketplace plugin behind this workflow is the official Excalidraw MCP app, listed in the Claude marketplace under the name Excalidraw.